Having read the open protocol specification closely, a payroll-software engineer named Dele assumes it tells him everything needed to make his integration work with Claude. A colleague asks whether Claude adds rules of its own.

According to `build-mcp-server`, the entry skill in Anthropic's mcp-server-dev plugin, it does. The Model Context Protocol (MCP) spec is generic, while Claude has additional auth types, review criteria and limits. For that reason the skill instructs Claude to load Claude-specific context first. Before answering questions or scaffolding anything, Claude is to fetch the full export of the Claude connector docs:

```
https://claude.com/docs/llms-full.txt
```

The aim is guidance that reflects Claude's actual constraints. For Dele, this means the skill intends its advice to draw on the connector docs, since the generic spec alone leaves out those Claude-specific additions.